A plan of 2030 in `each` and 520 in `box12` stays as two numbers on the claude-for-manufacturing pulse day record, because totals are never added across units. Planned output and good output are both stored as unit-to-number objects, such as `{each: 2030, box12: 520}`, in `planned_qty` and `actual_qty`. A missing planning export makes the first null, and a missing production export makes the second null. If any match behind the totals depends on an unapproved normalization, the required flag `output_provisional` is set to true.